**JAKALA and the AI Factory**

JAKALA is a data and AI company with its headquarters in Milan. It has more than 3,600 people across 30+ countries, and its clients work in banking, insurance, luxury hospitality, telco, cruise, and education. Anthropic's case study of the company lists it as a large professional-services customer in the EMEA region, with the Claude Agent SDK as the featured product.

The company's flagship offering is called the AI Factory. It is an integrated delivery model, which means that three things are combined into a single governed engagement: JAKALA's proprietary data infrastructure, its in-house AI products, and production agents.

The AI Factory grew out of earlier work. For more than a decade JAKALA had been developing hundreds of AI/ML models in-house, among them propensity models, segmentation, marketing mix modeling, geospatial analytics, and recommendation systems. Turning that work into one repeatable delivery model across regulated industries required a reasoning engine that enterprise customers could trust. Marco Di Dio Roccazzella, Global Managing Director of JAKALA's Data and AI Business Line, described the problem this way: "The bottleneck was not model availability. It was model trustworthiness inside multi-step agentic workflows at enterprise scale."

Claude now fills the role of reasoning engine, and it appears in two places. On the productivity track, Claude Enterprise is deployed to more than 3,000 employees, a group that includes data scientists, AI consultants, planners, platform engineers, and corporate functions. On the production track, a network of agents built on the Claude Agent SDK does the work, and these are the agents that JAKALA deploys inside client environments.